You can keep a Claude API conversation going after an invalid tool call instead of resending the request with revised tool definitions. Tell Claude what was wrong with the call, and it can try the tool again with the gap filled. Limit how many such retries your loop allows.

```json
{
  "role": "user",
  "content": [
    {
      "type": "tool_result",
      "tool_use_id": "toolu_01A09q90qw90lq917835lq9",
      "content": "Error: Missing required 'location' parameter",
      "is_error": true
    }
  ]
}
```

The mechanism is a `tool_result` block whose `is_error` field is `true`.